**Diagnosis: an export link with a key in it fails in Claude's web fetch tool**

An application on the Claude API has a client-side tool, `get_export_link`, that returns an address ending in `?api_key=...`. Claude passes the address to web fetch, and the `web_fetch_tool_result` block carries the error code `url_not_allowed`.

**Is it a question of where the link came from?** No. Client-side tool results are an allowed URL source by default, and a problem of origin has its own code. `url_not_in_prior_context` appears when the address never occurred earlier in the conversation, or when it occurred only in places that the tool's `url_sources` parameter excludes. Neither describes this result.

**What triggered the refusal?** The address appears to contain a credential. Web fetch refuses URLs that seem to hold an API key, a password, or similar, unless the same credential is present in the system prompt or in the text of a user message. Here the key was seen only in a tool result, and that does not count.

**What is the fix?** Have the application include the URL in a user message. The credential check then passes.

**What if the code persists?** `url_not_allowed` has other causes, and moving the link into a user message does not address them:

1. Domain filtering rules block the URL. Check `allowed_domains` and `blocked_domains` on the tool, and check your organization's settings, which also apply.
2. An Anthropic-side restriction applies. Private addresses are one example, which matters if the export service lives on an internal network. A site's `robots.txt` is another.